JSON bodies carry the Claude Managed Agents calls that create agents, start sessions and send events, but a file upload to Claude Platform is built differently. It has no JSON body and no `Content-Type: application/json` header. The file is submitted as a form instead, with `x-api-key` and `anthropic-version: 2026-10-21` as the headers you set. The destination is `POST https://api.anthropic.com/v1/files`, and the form field is called `file`. In cURL it is written like this:

```bash
-F "file=@path/to/file.txt"
```